# Runbook: updating response handling for Claude Haiku 5.5

Most migration effort goes into requests, but the code that reads Messages API responses also needs work when moving to Claude Haiku 5.5.

1. **Stop trusting position.** A response holds a list of content blocks, each with a `type`. Code that treats the first block as the answer should choose blocks by `type` instead. Thinking is part of the picture by default on Claude Haiku 5.5: a request that omits `thinking` runs with adaptive thinking. A request that still sends `thinking: {"type": "enabled", "budget_tokens": N}` gets a 400 error and must send `{"type": "adaptive"}` instead.

2. **Add a branch for refusals.** The `stop_reason` field says why a response ended. Claude Haiku 5.5's safety classifiers can decline a request, which shows up as `stop_reason: "refusal"`. The model has no server-side fallback, so handling the case is up to your code.

3. **Carry full history through any fallback you build.** If your refusal branch, or a router elsewhere, sends the conversation to a different model, keep sending the whole conversation history. Be aware that some model switches drop the conversation's reasoning.

4. **For code coming from Claude Haiku 3.5 or Claude Haiku 3, cover more cases.** Handle `model_context_window_exceeded` alongside `refusal` as a stop reason. Where the code compares a tool call's string parameter to an expected value exactly, allow for trailing newlines. Review the prompts as part of the same change.

Steps 1 to 3 apply whichever Haiku model you start from.